Suppose a Bundle has a `bearer` credential whose headers don't include `Authorization`, and Claude sends a matching request with its own `Authorization` header. That header is still stripped. The same holds for matches on `basic`, `gcp_service_account_key` and `oauth2_jwt_bearer` credentials, the other types managed through the beta Claude Tag API for Claude Enterprise organizations. Claude Tag itself performs the removal.